# Worked Example: Checking a Model Lineup Against Three Platforms

A team operates long-running, tool-heavy tasks and wants threshold compaction, the Claude Platform beta in which the API summarizes older context automatically at a token threshold. It uses four models and is weighing three platforms, all of which expose the feature through the Messages API.

**Step 1: write down the lists.** Claude Models on Google Cloud (Google managed) and Microsoft Foundry (hosted on Anthropic) share a single list: Claude Haiku 5.5; Claude Sonnet 4.6, 5, 5.5 and 5.6; Claude Opus 4.6, 4.7, 4.8, 5, 5.5 and 5.6; Claude Mythos 5, 5.1 and 5.2; and Claude Fable 5, 5.1 and 5.2. Microsoft Foundry (hosted on Azure) covers Claude Opus 5.5, 5 and 4.8; Claude Sonnet 5.6, 5.5 and 5; and Claude Haiku 5.5.

**Step 2: compare.**

| Team's model | Google managed | Foundry on Anthropic | Foundry on Azure |
| --- | --- | --- | --- |
| Claude Fable 5.2 | Beta | Beta | Not listed |
| Claude Opus 5.6 | Beta | Beta | Not listed |
| Claude Sonnet 5.6 | Beta | Beta | Beta |
| Claude Haiku 5.5 | Beta | Beta | Beta |

**Step 3: conclude.** The full lineup fits the first two platforms. Azure hosting covers only the Claude Sonnet 5.6 and Claude Haiku 5.5 workloads as they stand.

**Step 4: plan the request.** Each call to `/v1/messages` sends the header `compact-2026-01-12` and places a `compact_20260112` edit in `context_management.edits`. The two strings look alike but are not interchangeable. The application should also expect the compaction result in the response, because results are returned and round-tripped statelessly through the API response.